Kwame manages developer laptops at a game studio on a Claude Team plan. He is about to push the studio's plugin out to Claude Code through managed settings, and the marketplace, the Git repository listing the plugin, is private. Several newly imaged laptops have never been set up to pull from it.

Those laptops need attention first. With Claude Code managed settings, every machine fetches the marketplace on its own. When the repository is private, the fetch relies on whatever Git credentials that machine already has. Kwame therefore makes sure each laptop has credentials for the repository alongside setting `extraKnownMarketplaces` and `enabledPlugins`.

The other rollout route for Team and Enterprise plans works differently: organization settings on claude.ai read the repository through the organization's GitHub or GitLab connection, and members need no access.